**I'm stuck in a loop. Every time I try to connect Microsoft 365 to Claude, Microsoft asks me to verify, I do it, and I land on the sign-in screen again. Who can fix this?**

Your Microsoft Entra administrator is the person to ask. When Microsoft repeatedly asks for verification or returns you to sign-in while you connect Claude's Microsoft 365 connector, a Conditional Access policy may be blocking the connection. That is a possible cause, so it needs checking.

Point the administrator to the Claude help center entry titled "Conditional Access is blocking the connection": https://support.claude.com/en/articles/12542951-set-up-the-microsoft-365-connector#h_c7635fb6e2